**My team added a plugin marketplace from GitHub and a handful of remote connectors in Claude Desktop on our cloud provider. Does that all survive the move to Claude Enterprise?**

The marketplace can, but the connectors won't. Plugin marketplaces that users added over HTTPS from github.com, gitlab.com, bitbucket.org, or a GitHub Enterprise host your organization connected to Claude migrate once the administrator has turned on the skills settings. Claude must be able to access the repository. Users then install the plugins they want in **Plugins** or **Customize > Plugins**, whichever their sidebar shows. Remote connectors, marketplaces from anywhere else, and plugins that users didn't upload aren't migrated, so plan to set those up again in Claude Enterprise.